Share chats and Share cloud sessions are two Claude Team settings in Organization settings > Data and privacy. They work together in the unified Claude experience (Chat and Cowork unified), where a chat continues in a cloud environment when a task needs to run code or work with files. A chat that has used its cloud environment can be shared only when both settings are on.